**Why do I see only `user` and `assistant` in tool examples?**

*I learned tool calling on another provider where results had their own `role: "tool"` message. Every Claude API sample seems to skip it. Are they simplified?*

They are complete. The Claude API has no special `tool` or `function` role, and it builds tool use into the two ordinary roles. A message contains an array of `text`, `image`, `tool_use` and `tool_result` blocks. Claude's request to call a tool is a `tool_use` block in an `assistant` message, next to AI-generated content. Your answer is a `tool_result` block in a `user` message, where client content also goes:

```json
{
  "role": "user",
  "content": [
    {
      "type": "tool_result",
      "tool_use_id": "toolu_01A09q90qw90lq917835lq9",
      "content": "15 degrees"
    }
  ]
}
```

Within that `user` message, `tool_result` blocks must come before any text.